Tomorrow morning a managing partner meets a prospective investor she knows little about. She has time to read one page, and she wants to see where each fact on it came from.

The investor-tearsheet skill in the Juniper Square plugin for Claude is made for this. It preps a GP (general partner) for a meeting with an LP (limited partner, an investor in the fund) or a prospect by producing a tearsheet, a one-page summary. The tearsheet draws on two kinds of material: Juniper Square data and the organization's public footprint. It is source-attributed, so she can see the origin of what it says, and it is published as a Claude artifact. When she next sits down with an existing LP, investor-tearsheet serves that meeting too.